**How a new MCP server should log**

For a new Model Context Protocol (MCP) server, the recommended ways to log are writing to `stderr`, if the server uses the stdio transport (standard input/output between processes on one machine), or using OpenTelemetry. These two take the place of a server feature that MCP lists as deprecated as of protocol version `2026-07-28`, namely protocol logging.